Credentials for Claude Enterprise MCP tunnels have lifetimes. The tunnels are also subject to maximums. Both kinds of bound are collected in one reference topic, Limits and credentials. An administrator who runs a tunnel so that Claude can reach an MCP server consults that topic for the length of a credential's lifetime and for the value of each maximum.